**Looking for the containers endpoint in the Claude Managed Agents API and can't find one. How do I configure a container?**

You can't find it because it doesn't exist: the Container has no API endpoint. Configuration happens one level up, on the Environment, which you manage at `/v1/environments`.

Think of the pair as template and instance. An Environment is a template that defines the configuration for provisioning containers. The Container is what results from it, an isolated compute instance where the agent's tools (bash, file operations, code) execute. A session references an environment, along with an agent ID and initial instructions. To influence how a container gets provisioned in Claude Managed Agents, work with the Environment.